**Q: Does Anthropic's Terraform provider only talk to the Claude API, or can I point it at AWS or Google Cloud?**

You can point it at a cloud platform. Add a `platform` argument to the `provider "anthropic"` block and pick the value for where your resources live:

* `"aws"` selects Claude Platform on AWS.
* `"google_cloud"` selects Claude Models on Google Cloud (Anthropic managed).
* `"bedrock"` selects Claude Managed Agents on Amazon Bedrock.

Two of those run on AWS, so choose carefully: `"aws"` and `"bedrock"` are different platforms. Each value comes with its own required arguments. Here is a complete Google Cloud block:

```hcl
provider "anthropic" {
  platform             = "google_cloud"
  google_cloud_project = "my-project-id"
  workspace_id         = "wrkspc_01AbCdEf23GhIj"
}
```

The provider's page on the Terraform Registry lists every argument.